**Trying a key does not clear the refusal**

Ski reports for a mountain resort are drafted by a small service on Claude Platform on AWS. Its signed requests come back with a 403 `permission_error` that mentions `sts:TagGetWebIdentityToken`. Suspecting the signature, the developer considers switching from SigV4 signing to an API key.

Changing the authentication method would not help. The message names the action that was denied, and here the calling principal is missing an AWS STS permission. Every principal needs both `sts:GetWebIdentityToken` and `sts:TagGetWebIdentityToken`, whether it uses SigV4 or an API key. Holding the `aws-external-anthropic` actions, such as `aws-external-anthropic:CreateInference`, does not make up for either one.

The fix is to allow the named action in the principal's IAM policy and confirm that the other STS action is allowed too:

```json
{
  "Effect": "Allow",
  "Action": ["sts:TagGetWebIdentityToken"],
  "Resource": "*"
}
```